# Reading release-stage labels: beta, research preview, and deprecated

Claude Platform features ship under labels, and a dependency inventory should record them. These examples come from October 30 to November 9, 2026.

**Beta with a header**

- *Message threads* (November 2) used the `message-threads-2026-08-12` beta header on the Messages API. They gave long conversations and agent loops smaller requests and a lower time to first token on the Claude API, Claude Platform on AWS, Claude Models on Google Cloud (Anthropic managed), and Claude in Microsoft Foundry.
- *Sign out everywhere* (November 5) was an Admin API capability with a beta header, for members of a Claude Enterprise (claude.ai) organization. Membership survived the request, signing in again was possible, and some things were not ended by it.

**Other betas**

- *The IP allowlist* (November 5) was configured in the Claude Console. An organization could enter as many as 1,000 IPv4 or IPv6 addresses or CIDR ranges, and unlisted addresses were refused by covered services, narrowing where a leaked API key worked.
- *Security posture data* (November 5) joined the Compliance API for Claude Enterprise organizations. A call to `GET /v1/compliance/organizations/{organization_id}/security_posture` returned the organization's current Security posture results.

**Research preview**

- *Dreams* carried this label when it added support for Claude Fable 5.2 on November 9, that model's launch day.

**Deprecated**

- *Fast mode for Claude Opus 4.8* was deprecated on October 30. The label applied to that pairing of feature and model, not to fast mode as a whole: Anthropic pointed developers to Claude Opus 5.5 to continue using it.